# Decision guide: fix it yourself, or ask someone else?

Some Claude Code messages can be handled from your own desk, and others need an administrator or the team behind a self-hosted runner. These five cases show where each one goes.

**Handle it yourself in VS Code**

*`Settings file is empty, and another program may still be writing it: <path>`.* Wait a minute and try again. Edit the file only if the message comes back, and then put `{}` in the file named at `<path>`.

*`Cloud sessions are unavailable while CLAUDE_CODE_DISABLE_NONESSENTIAL_TRAFFIC is set`.* Claude Code in VS Code shows this while that variable is set. Reach your cloud sessions in the browser at claude.ai/code instead.

**Ask your administrator**

*`Voice dictation is turned off by your organization`*, in VS Code. The question to bring to the administrator is whether voice dictation is available for your organization.

**Either you or the runner's team**

*`This runner couldn't reach bitbucket.org over SSH`*, also worded `could not reach bitbucket.org over SSH`, in a self-hosted environment. The remedy is a set of SSH config steps printed in the runner's log. You can carry them out, or you can pass the job to the team that manages the runner.

**Start from a named setting**

*`This session belongs to a different organization than required`*, in a self-hosted environment. The setting behind this message is `forceLoginOrgUUID`, so read about that setting first and mention it by name when you ask for help.